A reviewer who wants to know which policy categories apply, or whether an enforcement action was taken, finds that in a record that also lists identifiers, status, and timestamps. The text of the prompts and responses isn't in it. The record only references the related Transcripts, Anthropic's readable copies of that text. In Enterprise Frontier Safeguards, a beta feature, this record is the Safety Case.